When an accountant's tax-season duties end, the firm's HR integration tries to reset her Claude allowance by looking up the standard figure and writing it back as a personal cap. That leaves a personal limit in place when the firm wants her to inherit the default again.

Removing the override does what the firm intends. In the Spend Limits API for Claude Enterprise organizations, `DELETE /v1/organizations/spend_limits/{spend_limit_id}` deletes a per-user override, and the member then falls back to any inherited seat-tier, group, or organization default. With the Python SDK:

```python
import anthropic

client = anthropic.Anthropic()

deleted = client.beta.organization.spend_limits.delete(
    "spl_01RsTuVwXyZaBcDeFgHiJk"
)
print(deleted.id)
```

The Enterprise Admin API key needs the `write:spend_limits` scope. Rows at the seat-tier, group, or organization level cannot be deleted through this endpoint, so pass the ID of the member's own override.